**Many routine steps, one plan that matters**

A multistep research pipeline spends most of its turns on mechanical steps, but its result depends on a strong plan. Computer use and coding agents share that shape. For these jobs, a cheaper Claude model (the executor) can produce most of the tokens at its own rates and call on a more intelligent model (the advisor) for strategy, which yields quality near that of the advisor working solo. Expect a smaller gain when the executor is nearly as capable as the advisor. Claude Platform offers this pattern in beta as the advisor tool.